# Timeline: Okonkwo Mechanical's July Calendar Across Two Runs

This timeline traces the worked example for the social-content-engine skill in Anthropic's small-business plugin, part of the knowledge-work-plugins repository. Okonkwo Mechanical is an invented HVAC company with four techs, run by Ray Okonkwo.

**Start of Run 1.** Ray asks, "We've gone quiet on Facebook. Can you get us posting again?" No calendar exists yet, so Claude says so and settles a cadence first. Ray picks two posts a week for 30 days on Facebook and Instagram, plus one email for service-plan renewals.

**End of Run 1, social posts.** Scheduling cannot happen inside HubSpot, because Ray is on the Starter plan and that plan lacks social scheduling. Claude hands him `content-calendar-july.csv`, which carries the planned dates, captions and images, for import into Buffer or Later.

**End of Run 1, email.** The renewal email planned for Jul 11 is plain text. Claude tells Ray that it has not been placed in any queue and that he should paste it into his email tool when he is ready to send.

**Run 2, three weeks later.** A calendar now exists, and Claude opens it before doing anything else instead of rebuilding it. The status report lists 6 posts published between Jul 8 and Jul 25 and 2 posts still queued through Jul 29.

**Jul 30.** Claude's report names this as the date the content gap starts.